**What did Anthropic announce with AWS on December 3, 2024? I remember something about a new chip.**

There were two main pieces. Anthropic said that, as part of its expanded collaboration with AWS, it had begun optimizing Claude models to run on AWS Trainium2, which it described as AWS's most advanced AI chip. It also said it was adding support for model distillation in Amazon Bedrock, a technique for bringing the intelligence of larger Claude models to its faster and more cost-effective ones. As a preview of what Trainium2 made possible, Claude 3.5 Haiku gained latency-optimized inference in Amazon Bedrock that day.